Claude Opus 5.5 accepts two kinds of input, text and images, and produces one kind of output, text. Its training data cutoff is June 2026. Its reliable knowledge cutoff, defined as the date through which the model's knowledge is most extensive and reliable, is June 2026 too. The model is a legacy Opus release whose ID on the Claude API is `claude-opus-5-5`.